To create the Cloud Storage buckets for an Enterprise Frontier Safeguards (EFS, beta) platform on Google Cloud, sign in, initialize Terraform, save a plan and apply it:

```bash
gcloud auth application-default login
terraform init
terraform plan -out=efs.plan
terraform apply efs.plan
```

The configuration is a `main.tf` placed beside the `module` folder. Each region gets a `name`, `location` and `endpoint_group` in the `buckets` map, and the organization ID comes from the Claude Console's organization settings. This example covers the `eu` region:

```hcl
module "anthropic_cms" {
  source           = "./module/cms-setup"
  project_id       = "BUCKET_PROJECT_ID"
  anthropic_org_id = "YOUR_ANTHROPIC_ORGANIZATION_ID"
  contents         = "records_transcripts_cases"

  buckets = {
    eu = {
      name           = "YOUR_BUCKET_EU"
      location       = "europe-west4"
      endpoint_group = "eu"
    }
  }
}

output "anthropic_enrollment" { value = module.anthropic_cms.enrollment }
```